**Who processes prompts on each AWS route to Claude**

A developer is updating the architecture notes for an e-commerce product-description generator. The notes say that AWS handles the prompts and outputs. She wonders whether that remains true after a move from Amazon Bedrock to Claude Platform on AWS, since both run through her AWS account.

It does not. On Amazon Bedrock, AWS is the data processor, and Anthropic does not retain inference inputs or outputs. Anthropic's Zero Data Retention (ZDR) program does not apply there. On Claude Platform on AWS, which Anthropic operates, Anthropic processes inference data as an independent data processor, and ZDR is available on request through an Anthropic account representative.

One rule spans both. Covered Models, a group that includes Claude Opus 5.6, carry a data retention requirement, and it applies on Bedrock and on Claude Platform on AWS alike. Staying on Bedrock does not remove it.